For a film festival's submissions desk, a developer wants a different icon beside each action that the agent takes: working with files, querying a connected external server, or calling the festival's own screening calendar. She planned to guess the category from tool names.

Claude Managed Agents already puts the category in the event type:

| Tool kind | Call event | Result event |
| --- | --- | --- |
| Built-in (`agent_toolset_20260401`) | `agent.tool_use` | `agent.tool_result` |
| MCP tool | `agent.mcp_tool_use` | `agent.mcp_tool_result` |
| Custom tool | `agent.custom_tool_use` | `user.custom_tool_result` |

The icon can be chosen from the call event's `type`. The last row differs in direction. For a custom tool such as the calendar lookup, the client supplies the result by sending `user.custom_tool_result` to `POST /v1/sessions/{id}/events`, after checking the call's `evaluated_permission`. The stream then echoes that event back.